While rewriting a construction-estimating prototype from Python to TypeScript, a developer reaches the onboarding step that registers each contracting firm with Anthropic. He needs to know whether the method keeps its name, and which part of the result to save.

That step creates a user profile, the record that lets Claude API requests be attributed to one end customer. The Python SDK spells it like this:

```python
profile = client.user_profiles.create(name="Example Corp")
```

In the TypeScript SDK, the same operation is `client.userProfiles.create`. The `id` of the returned profile (`profile.id` above) is the user profile ID, a `uprof_` value to send with every request for that firm. The SDKs have a `user_profile_id` argument for it, in each SDK's casing.

Because creation isn't idempotent, the ID belongs on the customer record. The firms use his product and don't buy API access, so `access_type` stays at its default, `application`.